# Design note: what Claude Code 2.1.304 gave mod authors

A mod extends Claude Code through hooks, which respond to events such as `tool.check` and `settings.read`, and it can draw in the interface. Version 2.1.304, released on October 19, 2026, changed four things that affect how a mod is designed.

**Knowing whether a call changes anything.** The `tool.check` event gained `e.isReadOnly`, which is set when the tool call being checked is read-only. A hook can use the flag to treat read-only calls differently from the rest.

**Requiring a human decision.** A mod's answer to `tool.check` could now include this field:

```js
decider: "person"
```

With it, the ask can be approved in two ways only: through the permission dialog or through a host's callback. Where nobody can be asked, Claude Code refuses the ask and gives the mod's reason. The reason should therefore make sense to someone who reads it after the refusal.

**Shaping the final settings.** From this release, `settings.read` hooks received each settings layer and could rewrite the merged settings. That lets a managed mod turn an organization's setting into a ceiling. The `cleanupPeriodDays` value, which the retention sweep uses, is among the settings that can be capped this way.

**Where drawings appear.** The VS Code extension added mod drawing in the chat panel for sessions on Amazon Bedrock, Google Vertex AI and Microsoft Foundry, for sessions behind an LLM gateway, and for sessions with telemetry turned off. An author whose users work in those setups can count on the chat panel from 2.1.304.

Run `claude --version` to confirm which version is installed before relying on any of these behaviors.